`timeout` is the way to limit how long `kubectl` commands run in the `spawn-runner` hook that starts on-demand Claude Code self-hosted runners behind the self-hosted Agent Proxy (public beta). Start each command with it, and turn its exit status 124 into exit 1 so that the session retries. The hook's policy check follows this pattern:

```bash
timeout 10 kubectl -n claude-runners get networkpolicy claude-runner-egress >/dev/null || { echo 'egress policy check failed or timed out' >&2; exit 1; }
```

Avoid the `--request-timeout` flag in a pod with no kubeconfig file: it makes the commands ignore the pod's service account and connect to `localhost:8080`.